**Q: Does switching out of 3P mode log me out of my connectors? I figured changing modes revoked everything.**

It doesn't revoke them on a device configured by MDM, a local file, or a bootstrap server, where the migration to Claude Enterprise isn't turned on. When you switch from Claude Desktop on third-party (3P) to standard Claude Desktop, the connector sign-ins that you made outside **Code** stay in place. Standard Claude Desktop doesn't use them while you're in that mode. When you switch back, Claude Desktop on 3P uses the same sign-ins again. Switching modes is therefore not a way to revoke a connector's access.